The basic webhook handler in the Zoom plugin's Team Chat guide is an `app.post('/webhook', ...)` route that works in three steps. It verifies the signature, extracts `event` and `payload` from `req.body`, and then switches on the event to call a handler for one of five event types.

```javascript
verifyZoomWebhookSignature(req);
const { event, payload } = req.body;
switch (event) {
  case 'endpoint.url_validation':
    return handleUrlValidation(req, res);
  case 'bot_installed':
    return handleBotInstalled(payload, res);
  case 'bot_notification':
    return handleBotNotification(payload, res);
  case 'interactive_message_actions':
    return handleButtonClick(payload, res);
  case 'app_deauthorized':
    return handleBotUninstalled(payload, res);
}
```